**`claude_code_key_creator_not_member` and `organization_on_hold`**

`claude_code_key_creator_not_member` and `organization_on_hold` are two endpoint-specific error codes that the Claude API's beta Create Environment endpoint (`POST /v1/environments`) can return. Both come with HTTP status 400, and each appears in the response body as the value of `error.details.error_code`. The endpoint's third specific code, `environment_create_disabled`, uses status 403 instead, and the general HTTP errors remain possible as well.